A data analyst has asked an agent in an OpenShell sandbox to fetch one dataset, and the request is blocked with `policy_denied`. She wonders whether the agent will ask for the whole internet to be opened or hunt for a way around the block. NVIDIA's OpenShell Policy Advisor guide (v0.1.2, included in anthropics/claude-quickstarts) instructs the agent to do neither.

The goal it sets is to "Draft the smallest policy proposal that allows the user's current task without giving the sandbox broad new network access." A proposal is a request to add one or more narrow network rules to the sandbox's policy. The developer approves or rejects it, and the guide tells the agent plainly, "do not try to bypass policy." For the analyst's task, the agent should ask only for the access that this download needs and leave the decision to the developer.